Linked billing for the Claude API (beta) leaves three customer steps outside the developer's product: approving the app, setting any spend cap for it, and unlinking it. All three happen on Anthropic's pages, and Anthropic also emails customers about the connection. This affects two groups at the developer's company. Product and support teams have to be able to explain those steps to customers, and engineers have to plan for what the app can't see.